Study Participation Data, the responses, metadata and account data collected from participants in Anthropic research studies, surveys, or interviews, may be disclosed to the categories of recipients set out in the Anthropic Privacy Policy under "How We Disclose Personal Data" / "Recipients". In particular, Anthropic may share it with select third parties such as external researchers or journalists, in order to support open research and inform public understanding.